HIPAA status for thinking, the Claude Platform feature in which Claude reasons through a problem before it answers, is Eligible. The endpoint it applies to is `/v1/messages` with `thinking`. One exception comes attached: thinking titles, the short status lines shown while Claude thinks, are not HIPAA eligible. A developer working under HIPAA therefore keeps thinking in Messages API requests and omits titles. Sending the titles beta header, `thinking-display-titles-2026-12-01`, from a HIPAA-enabled organization returns a 400 error.